**Q: Long prompt, lots of material. Where does the important stuff go?**

At the beginning or the end. For long contexts, Anthropic's guide "Best practices for prompt engineering for 2026" (November 10, 2025) recommends structuring the information clearly and putting the most critical details in one of those two positions. If you are pasting in a lengthy report, for example, the key instructions would go before it or after it, not partway through.

The same passage adds a suggestion for complex tasks: consider whether breaking them into focused subtasks would improve the quality and reliability of each component.